**Will switching to Claude's redesigned layout wipe my chats or change my plan?**

I keep hearing about a new look for Claude and I'm nervous to try it. I have months of project work in there.

**Answer:** Nothing you've built is affected. The new look is a redesigned layout for Claude on the web and in Claude Desktop, currently in beta, and it changes how you find your way around. Your chats, projects, and artifacts stay as they are, and so do your plan and the models you can use. Some features sit in different places, such as older chats moving into a sidebar area called Library, but the content carries over. If you don't like it, you can switch back to the old look from the account menu on your computer.